Bash, text editor and memory are the client-side members of the Claude API's Anthropic-provided tool set. For each of them, Anthropic fixes the tool's name, its schema and the pattern in which Claude uses it. Running the calls is the developer's job. Claude emits a tool call, and the harness (the application code that handles Claude's tool calls) carries it out. Anthropic also provides reference implementations for client-side tools.